**Does the Zoom plugin for Claude have anything on Zoom Contact Center for the web, or is it only about meetings?**

It covers Contact Center on the web too. The Zoom plugin, kept under `partner-built/zoom-plugin` in Anthropic's knowledge-work-plugins GitHub repository, is a Claude plugin for planning, building and debugging Zoom integrations, and it includes a contact-center skill. That skill has a file called the Web Reference Map, at `skills/contact-center/web/references/web-reference-map.md`. The map lists API, event and method names for four surfaces: the engagement APIs and events of a Contact Center App, the Campaign SDK, the video client and Smart Embed. It also links the primary Zoom developer docs for web get-started, chat, video, campaigns, the SDK reference and Smart Embed.